A developer at a fintech company builds a viewer for transcripts of sessions that ran on engineers' laptops. Fetching one enormous session returns a 429, and the alerting system files a ticket claiming the company has blown through its quota. Traffic was light at the time.

One 429 in the Claude Compliance API is different from the rest. On a very large session, the local session messages endpoint, `GET /v1/compliance/apps/sessions/local/{session_id}/messages`, might return the response called Server busy reading large transcripts. Local sessions are those that run on users' machines. This 429 is not a rate limit and not a limit on your organization. It comes from no request budget, including the shared 600 requests per minute per parent organization, and only the local session messages endpoint returns it. The alerting system should keep it separate from quota alarms.